Manatal's listing in the Claude marketplace claims that having recruiting data within reach in Claude lets users "move faster on decisions that matter." The listing names three examples of such decisions: shortlisting candidates, preparing for meetings and reviewing the pipeline. This benefit is the listing's own description of what the Manatal plugin for Claude offers.